How did a run's reviewer agent come to interpret the word "passed"? If the agent was defined by the run's own plan, the answer may sit in the system prompt that the plan wrote for it, and that prompt is visible at no paid turn. In Claude Managed Agents (beta), the plan is the dynamic workflow, and each agent works in a thread, its own isolated event stream. For any agent the workflow defined, the prompt appears on the thread's `agent`, in the field named `system`.